An invitation to a Claude Enterprise (claude.ai) organization that went to the wrong person can be withdrawn before it is accepted, using the Admin API call `DELETE /v1/organizations/invites/{invite_id}`. To check where an invitation stands, send `GET` to that same path, or to `/v1/organizations/invites` for the list. Inviting the intended person is then a `POST` to `/v1/organizations/invites`.